**`blocks_modified` on tool traffic: two patterns**

`blocks_modified` is a diagnosis kind in the Claude API's preserved thinking check, which accepts a replayed `thinking` block only when the conversation before it is unchanged. Two of its patterns cover tool traffic. `tool_results_rewritten` means that the client trimmed or cleared `tool_result` content after sending it. `tool_use_rewritten` means that the client re-encoded or normalized an earlier `tool_use.input` on replay. Both are edits to the history.